"This extension is not affiliated with or endorsed by Brave Software, Inc." That notice appears on a listing in the Claude marketplace on claude.com, and it disclaims two things, affiliation and endorsement. The extension it refers to gives Claude control over Brave Browser tabs, windows and navigation, and it is listed under the name Brave (AppleScript).